**`issuer_url` and `jwks` for a GitHub Actions federation issuer**

`name`, `issuer_url` and `jwks` are the arguments passed to `client.beta.organization.federation.issuers.create()` when GitHub Actions is registered as an issuer for workload identity federation (WIF) in the Claude Admin API. The URL is `https://token.actions.githubusercontent.com`, and `jwks` is `{"type": "discovery"}`.

```python
issuer = client.beta.organization.federation.issuers.create(
    name="github-actions",
    issuer_url="https://token.actions.githubusercontent.com",
    jwks={"type": "discovery"},
)
```

The request must be authenticated with an `org:admin` OAuth token; an API key does not work. Python SDK releases from August 26, 2026 on provide the method.